# Decision guide for plugin authors: will my version be `privileged`?

In Claude Enterprise organizations, the Plugins API labels a plugin version's `reach`, its extent on members' machines and beyond. Assume your version declares no MCP server, CLI, or equivalent, so it is not `remote`. A yes to any question here makes it `privileged` instead of `contained`.

**Is one of these paths present?**

| Path | Counted as |
| --- | --- |
| `monitors/monitors.json` | A monitor, a background command that runs throughout a session |
| `.lsp.json` at the root | A Language Server Protocol server |
| Any file in root `workflows/` | A workflow, a script Claude Code can run |

**Do you declare a hook or app settings?** Every hook type counts, even one that posts to a URL. So do settings applied to the member's app.

**Does any Markdown file pre-approve tools?** Look for `allowed-tools` in frontmatter across skills, commands, and every other Markdown file. An empty value is exempt. A value made up solely of `AskUserQuestion`, `TodoWrite`, or `ToolSearch`, in any combination, is exempt too. Adding any other tool to the list removes the exemption.

**Could a skill or command body trigger a shell command?** Shell command syntax beneath the frontmatter counts, as Claude Code can execute it before passing the text to Claude. Check also for text that becomes such a command once an argument or plugin option is filled in.

If every answer is no, the version can still be `privileged` when the server is unable to rule a condition out.

Do not use the `components` list to predict the outcome. It leaves out monitors, LSP servers, workflows, and app settings, all of which `reach` includes. A version with nothing in `components` can be `privileged`, or `remote` if another declaration makes it so.